Subcategories divide a user intent category (a label for what a customer wants) into narrower classes for ticket routing with Claude. Three examples show the pattern:

- Technical issue: hardware problem, software bug, compatibility issue, performance problem.
- Account management: password reset, account access issues, billing inquiries, subscription changes.
- Emergency support: critical system failures, urgent security issues, time-sensitive problems.